**A request that fails with a 5xx status**

Sometimes the service answering Claude Code's request for a model response returns a status code in the 5xx range. Such a failure is a server-side issue, and it tends to be temporary, so Claude Code's message advises trying again in a moment and checking service health if it persists. In the CLI, the Desktop app and cloud sessions alike, a 500 response of this kind is reported as `API Error: 500 Internal server error`.